**Worked example: launching a single-tenant product with Linked billing**

A company sells a coding assistant and runs one deployment per customer. It wants to bill Claude API requests to those customers through Linked billing, the Claude Platform OAuth (beta) feature in which customers link their organizations to an app. Anthropic invoices the company for its API usage and the company buys no prepaid credits, so it has invoiced billing.

**Credentials.** Because the product is single-tenant, the team chooses a separate credential for each customer. Linked billing offers this for single-tenant products and sandboxes, and each such credential is limited to one customer.

**Redirect URIs.** The app's redirect URI is on `auth.example.com`, and the product runs on `app.example.com`. Under the usual domain rules, a homepage on `app.example.com` wouldn't cover that sibling subdomain. The mismatch doesn't block this team, because the redirect URI rule for publishing doesn't apply to an invoiced organization. They prove no domain and set no homepage.

**Publishing.** With client authentication set up and testing done, an Admin opens the app in the Claude Console and clicks **Publish app**, then clicks **Publish app** once more in the dialog box. There is no Anthropic review, and the app is live at that moment.

**A later edit.** Some weeks on, the team changes the redirect URI and clicks **Save changes**. The edit is saved, with no domain check, confirmation step, or review after it. When a designer supplies a new logo, the upload saves the change in the same way, and removing a logo would as well.